**Q: My understanding is that the hiring help in the Claude for Nonprofits plugin stops at writing job ads. Correct?**

That understates it. According to Anthropic, the hiring skills in the Claude for Nonprofits plugin can write the job post, and they can also write the interview guide and the scoring rubric. Their coverage continues after a candidate is chosen: they can plan a new hire's onboarding and answer staff questions from the organization's own handbook. Anthropic lists these tasks under the heading "Build the team behind the mission." Hiring is one of four areas with ready-made skills in the plugin, alongside marketing, fundraising, and donor relations.